Sharing an MCP server with other people has three requirements: run the server over HTTP, add sign-in, and host it at a public HTTPS URL. This applies, for example, when colleagues want to use the server from the Claude app on the web or on a phone. A web page or a phone app can't start an MCP server on someone's computer, so a server that only runs locally is out of their reach.